**Listing who was taken out of a workspace**

An administrator who wants to know which members lost their place in a workspace can filter the Claude Compliance API activity feed to removals:

```
GET /v1/compliance/activities?activity_types[]=platform_workspace_member_removed
```

Each matching entry names the person who was removed through the tagged ID in `user_id`, and the workspace they were removed from through `workspace_id`. These entries have the type `platform_workspace_member_removed` and follow the `PlatformWorkspaceMemberRemoved` schema.